Jonas, a game developer, keeps a scratch file next to his project. Whenever he and Claude Code figure out something about the codebase, he jots it down so that the discovery survives until his next working session. He finds the note-taking tedious and often skips it.

Claude Code has a feature for this called auto memory. Claude builds it while it works, saving what it learns so the learnings carry over from one session to the next, and Jonas does not have to write anything. Auto memory differs from `CLAUDE.md`, the markdown file of instructions that a person adds to the project root. Jonas authors a `CLAUDE.md` himself for standards he wants followed, whereas Claude produces auto memory on its own.